Extra terms added to a GPL-covered work have to be findable from the source files they affect. Whoever adds them puts in those files either a statement of the terms or a notice saying where they can be found. The form makes no difference: the duty holds for permissive and non-permissive terms, whether they are written as a separate license or expressed as exceptions. This is a requirement of section 7 of the GNU General Public License v3.0, the license under which the third-party notices of anthropics/skills list FFmpeg 7.0.2.